**Limit on items in one Managed Agents system message?**

*How many pieces of text fit in a single `system.message` event? Can the list be empty? C# and Go here.*

The event accepts 1–1,000 text items, so an empty list falls outside the range and 1,000 is the ceiling. In the C# and Go SDKs the field is named `Content`, and in the Python SDK it is `content`.

A `system.message` is the event in Claude Managed Agents (beta) that appends privileged system-level context to a session on a supported model. Each item has a `type` of `text` and a `text` string. Written as a Python dictionary, an event with one item looks like this:

```python
{
    "type": "system.message",
    "content": [
        {"type": "text", "text": "The user's current timezone is America/New_York."},
    ],
}
```